# Worked Example: A Meeting That Does Not Start as Expected in Unreal

Suppose a developer is using the Zoom Meeting SDK in an Unreal project, and starting a meeting behaves differently from what the wrapper docs led her to expect. She works through "Unreal Common Issues", the troubleshooting guide in the partner-built Zoom plugin for Claude in Anthropic's `knowledge-work-plugins` repository.

**First, the symptom itself.** The guide has an entry for join/start behavior that does not match expectations. Following it, she sets the wrapper docs beside the base SDK semantics and compares the two. She also verifies token/signature validity and role alignment, the entry's other check.

**Second, the versions.** With the behavior still unexplained, she moves to the entry on version mismatch issues. She confirms whether her Unreal engine version is compatible with the package. Then she checks that the docs she has been reading come from the same release family as her wrapper package version.

**Third, conflicting references.** While looking up versions, she notices that the changelog and reference links seem inconsistent. The guide lists this under packaging contradictions and states the rule directly: "If changelog/reference links look inconsistent, trust runtime behavior + validated wrapper docs + controlled test matrix." She therefore relies on how the SDK behaves at runtime, on wrapper docs that have been validated, and on a controlled test matrix.

The order of steps in this example follows what the developer happened to notice. Each check comes from the guide's entry for that problem area.